# Design note: building an inventory from Claude Code's marketplace list

We want a small tool that reports where each developer's Claude Code plugin marketplaces come from. Its input is `claude plugin marketplace list --json`, which emits an array containing one object for each configured marketplace.

**Branch on `source`.** Objects don't all share the same keys, so the tool reads `source` first. Every field in this table is a string.

| Field | Present for | Meaning |
| :- | :- | :- |
| `name` | All sources | The marketplace's name |
| `source` | All sources | `github`, `git`, `url`, `directory`, `file`, or `claudeai` |
| `repo` | `github` | `owner/repo` |
| `url` | `git`, `url` | Clone or fetch URL |
| `path` | `directory`, `file` | Local path |
| `ref` | `github`, `git`, when pinned | Branch, tag, or commit SHA |
| `installLocation` | Not claude.ai entries | Where Claude Code cached the marketplace |

**Treat `installLocation` as optional.** A marketplace added from claude.ai is never cloned locally. Its object substitutes the identifiers `marketplaceId` and `organizationUuid` for `installLocation`, includes `status`, and includes `scope` only when one has been recorded.

```bash
claude plugin marketplace list --json \
  | jq -r '.[] | [.name, .source, (.repo // .url // .path // .marketplaceId)] | @tsv'
```

**Accept that the inventory covers added marketplaces only.** When a developer's terminal sessions sync plugins from a claude.ai account, the plain-text listing on Claude Code v2.1.273 or later closes with a `From claude.ai:` section. It names git-based and hosted marketplaces that claude.ai lists for the account but the developer hasn't added. The JSON form omits that section, so the tool can't report those from `--json`. Anyone who needs them should run the command without the flag.